An operations lead set up both a live and a test link to the firm's research provider and never removed the second. Now she wants to know which one a meeting prep will use and what gets passed along.

The `/pre-meeting` skill of Claude for Financial Advisors, Anthropic's plugin, defines the handoff to its research subagent. The dispatch contains the platform's name; every tool name found for it, exactly as written; the topics, each as the subject alone in plain words; and any content type, collection, author or period the advisor asked for. No household or account name, holding, balance, age or other client detail goes with it. When more than one connection exists (for example a production and a sandbox connector), Claude hands over one connection's tools: the one the advisor names, otherwise the first it found. It says in chat which one it used.